One trip plan in a travel-itinerary agent takes anywhere from four to twenty Claude API calls, and the app has stored the `usage` object from each. Averaging cost per call hides what a finished plan costs. For a free baseline, the `/claude-api cost-optimize` workflow rolls logged `usage` objects up per task, not per request, so all calls belonging to one itinerary are summed together. Four token counts are priced, each at its own rate: regular input, cache writes, cache reads and output. Cache writes carry a multiplier that depends on the cache duration, and cache reads cost a fraction of base input that differs by model. The developer takes rates and multipliers from the pricing page rather than from memory.